Tomás, a QA engineer, kept a notes file of prompts that he gave Claude Code over and over: one asked for edge cases in a function, and another asked for a test plan. Every use meant switching windows, finding the paragraph, copying it and pasting it into the terminal.

Custom slash commands replaced that routine. Claude Code 0.2.31, released on April 2, 2025, made Markdown files in `.claude/commands/` directories appear as slash commands, which are commands typed at the prompt with a leading slash. Using one inserted its prompt into the conversation. Tomás could save a prompt in a file such as `.claude/commands/edge-cases.md`:

```markdown
List the edge cases in the function we are discussing and propose a test for each.
```

The file then appeared as a custom slash command in Claude Code.